A game studio keeps its bug-triage agent defined in a file and syncs it with the `ant apply` command. A developer in a hurry proposes switching the model with a one-off script and updating the file some other day.

For a Claude Managed Agents (beta) agent managed with `ant apply`, that script would block the team's workflow. After the agent is updated any other way, the next `ant apply` refuses to run.

The model change goes in the agent's file. The developer writes `model` there as an object with the new model's ID and each chosen setting, for instance the ID `claude-opus-5-6` with `effort` set to `"medium"`, and then runs `ant apply`. Settings worth keeping must appear in the object, because moving to a new model replaces the whole `model` value and resets anything left out.